**Q: What tends to break when each team builds its own agent under one orchestrator?**

Anthropic's October 22, 2026 article "Building agents: When to fold subagents into your main agent loop" names five failure modes for large organizations:

- **Context management:** you must decide what context agents exchange, and details often get lost in the back and forth.
- **Subagent sprawl:** companies end up with hundreds of overlapping subagents, no enforced standards, and no specific owner.
- **The Frankenprompt:** every team adds a sentence to the system prompt, producing conflicting rules and no consistent voice.
- **Unvetted, overly localized evals:** teams add evals overly optimized for their own subtask, no one owns the whole set, and leadership decides on watered-down scores.
- **Latency:** multi-agent architectural complexity adds latency.